A ticket-booking company is porting its Python venue assistant to services in several other languages. The original shows Claude's output live thanks to a single argument, and engineers cannot find where the same argument goes elsewhere.

Streaming in the Claude SDK tool runner, the beta helper that runs tools and manages the agentic loop, is switched on in three different ways depending on the SDK.

| Mechanism | SDK | What to write |
| --- | --- | --- |
| Request parameter | Python | `stream=True` |
| Request parameter | TypeScript | `stream: true` |
| Method on the runner | C# | `runner.Streaming()` |
| Method on the runner | Java | `runner.streaming()` |
| Method on the runner | Ruby | `runner.each_streaming` |
| Dedicated constructor | Go | `NewToolRunnerStreaming`, then `runner.AllStreaming(ctx)` |

The TypeScript port can carry the parameter over. The C#, Java and Ruby ports build the runner and call its streaming method, while the Go port starts from the streaming constructor.